**What is the "notes on demand" pattern called?**

*For a design doc: my Claude agent would jot things down and look them up only when needed. Is there a proper term, and how do I justify it over loading everything at the start?*

The term is just-in-time context retrieval, a context engineering pattern that the Claude memory tool supports. The agent records what it learns in memory files and reads them back on demand.

The justification is session length. When an agent runs for a long time, loading all relevant information up front, or carrying it along, can overwhelm the context window. Retrieving on demand keeps the active context focused on the current task. The memory tool works with all Claude 4 and later models, and your application stores the files because the tool runs client-side.